**Describing a subagent that the Agent tool can invoke**

An application built on the TypeScript Agent SDK (`@anthropic-ai/claude-agent-sdk`) may need two details about an available subagent: which agent type it is and when it should be used. Identifiers like `"general-purpose"` and `"Explore"` live in a `name` string, and the guidance on when the agent fits lives in a `description` string. Together with an optional `model` string, these fields make up the `AgentInfo` type, which covers subagents invocable via the Agent tool.

```typescript
type AgentInfo = { name: string; description: string; model?: string };
```